**We have limited time to build an eval set for our Claude app. My instinct is a small batch of cases, carefully graded by people. Surely quality beats quantity?**

The advice recorded in the Claude Cookbook points the other way. A reference answer in the evaluation set of its guide "Retrieval augmented generation" (July 2, 2024) says that, when building an eval set for Claude, a larger number of test cases with automated grading is better than fewer test cases with high-quality human grading.

The guide itself grades automatically. Its end-to-end evaluation covers 100 questions, and a model judge (Claude 3.5 Sonnet in the recorded run) compares each generated answer with a reference and returns a true or false verdict.